**Neo Security and the Claude Compliance API**

Neo Security uses the Claude Compliance API, Anthropic's API for monitoring Claude activity in security tools, to bring two kinds of Claude Enterprise data into its console: conversation content and audit log events. Security teams get a user-attributed view of how Claude, Claude Code, and Cowork are used. That view sits alongside Neo's endpoint view of AI agents, MCP (Model Context Protocol) servers, and extensions. The Neo Security setup guide describes how to connect the integration.